Drivers use a parking app's Claude-powered helper to ask about signs and time limits. Its test script was written as a standalone file with its own prompt and its own call to Claude, which felt cleaner than importing from the main service. The production prompt has since changed twice, and the script raised no complaint.

That silence is the danger. In an eval of a Claude-powered application, the runner is the script that feeds each input example to the app. The `/claude-api build-eval` workflow has the runner call the app's actual entry point, the one production uses. A Claude call rebuilt from scratch diverges from production without any signal, so its scores measure something other than the real app.

The developer deletes the copied call and has the runner invoke the function that handles live driver questions.